The financial model at Pacific Community Ventures (PCV) uses a machine learning classifier trained only on data points from PCV's own lending history, Chief Data Officer Sachi Shenoy told Anthropic in June 2026. PCV, a community development financial institution (CDFI), was also helping a cohort of other CDFIs build customized financial models. Each of those models is trained only on the historical data of the CDFI it is built for.